Tomasz has just become development coordinator at a youth theater and wants to jump straight into drafting proposals with Claude. A colleague asks whether anything should be prepared first.

Two things should be, and each is set up once. The fundraising skills in the Claude for Nonprofits plugin, used in Claude Cowork, begin with a map and a voice guide. The `/where-things-live` skill creates the map, which lists each kind of record and where the theater keeps it. The `/org-voice-guide` skill creates the voice guide, a written description of the theater's writing style. Every other skill in the plugin uses both, so Tomasz should run these two before he asks for funder research or a grant report. Claude then knows where to look for records and how the drafts should sound.